**video_mgmt_channels:write and video_mgmt_channels:write:admin**

`video_mgmt_channels:write` and `video_mgmt_channels:write:admin` are the Zoom classic OAuth scopes described as "Manage video channels". The Zoom plugin in Anthropic's `knowledge-work-plugins` repository lists eleven APIs for each: Create a channel, Update channel, Delete channel, Channel actions, Create channel permissions, Update channel permissions, Delete channel permissions, Add channel videos, Delete channel videos, Add channel playlists and Delete channel playlists.